Mentions of deals and links to customer records help reveal which CRM, or customer relationship management system, an organization uses, and that is one item of context collected during plugin customization. The suggested search for it is "Salesforce" OR "HubSpot". It appears in "Knowledge MCP Search Strategies", the reference file that accompanies the cowork-plugin-customizer skill in Anthropic's knowledge-work-plugins GitHub repository.